Scoped API keys together with existing user permissions decide what can be accessed when Claude works with industrial machines and IoT data through the IronFlock connector. Those permissions are the ones already set up on the IronFlock side. Anyone who wants to use the connector must hold an IronFlock account and have an API key.